A call-center software team charts Claude usage hour by hour, split by the cost code on chats, and it works. Adding a split by project to the same request produces a `400` error.

Grouping by `tags.claude_apps[<key>]`, which includes chat and session tags, mostly shares the limits of grouping by project tag in Claude Platform's Usage and Cost Analytics API (beta, header `analytics-usage-cost-2026-08-24`). One such tag with no other dimension allows 31 days at `1d`, 3 days at `1h`, or 6 hours at `1m`.

Combining it with `claude_project_id` brings an extra rule: `time_bucket_width` must be `1d` or not set. The team either removes the project split to keep hourly buckets or switches to daily ones with this grouping:

```
group_by[]=claude_project_id
group_by[]=tags.claude_apps[cost_code]
```

If the request sets `time_bucket_width` to `1d`, `ending_at` is required.